A bakery franchise asked Claude for a local promo text per store. Its Java report lists only the stores that received one, and the marketing lead cannot tell what became of the rest.

Each response from the Message Batches API says how its request turned out. In the Java SDK, a `MessageBatchIndividualResponse` provides `response.customId()`, the ID given to the request, and `response.result()`, which has four possible outcomes: `succeeded()`, `errored()`, `canceled()` and `expired()`. Each is checked with `ifPresent`:

```java
String id = response.customId();
response.result().succeeded().ifPresent(ok -> System.out.println(id + ": ok"));
response.result().errored().ifPresent(failed ->
    System.out.println(id + ": " + failed.error().error()));
response.result().canceled().ifPresent(canceled -> System.out.println(id + ": canceled"));
response.result().expired().ifPresent(expired -> System.out.println(id + ": expired - resubmit"));
```

With all four branches in place, the report shows a line for every store's response, including those that produced no promo text.